In the data-flow diagram for a poetry feedback app, a developer draws a padlock between Anthropic's reviewers and the poems sent through the Claude Messages API. She assumes the staff-access reporting her company just obtained blocks views, or holds them until someone approves.

The padlock should be a logbook. Access Transparency records access; it neither grants nor restricts it. What Anthropic personnel can access is identical before and after the feature is enabled. The change is visibility: each human view of covered content, meaning prompts and responses sent through the Claude Messages API or Claude Code sessions on covered surfaces, writes an `anthropic_access` activity to the Compliance API Activity Feed.

Her diagram should show an arrow from Anthropic to that feed, labeled as arriving within 2 business days of the view. Her code consumes these events as an after-the-fact audit record.